**Repeating the current `served_version_id` on a pinned plugin**

`served_version_id` can be sent to `POST /v1/organizations/plugins/{plugin_id}` with the value the plugin already serves. In the Claude Enterprise Plugins API, when the plugin is pinned and has no version waiting, such a request alters no field and records no event. The version's content scan is not checked either. One effect remains: the pin is now set through the API, a state that no field of the plugin shows.